# Pull request description: hold queued messages while a session is at its budget

**Product:** Claude Managed Agents (beta, header `managed-agents-2026-04-01`), Python SDK.

## Problem

Our worker forwarded every queued item to the session and retried on failure. Once a session reached its budget, the hard cap on spend at public list rates, each `user.message` came back as a 400 error listing the events that the session accepts. The retries could never succeed, because a session at or over its budget rejects any event that starts new work.

## Changes

1. While the session's stop reason is `budget_reached`, the worker forwards only `user.tool_result`, `user.custom_tool_result`, `user.tool_confirmation` and `user.interrupt`. Messages wait in our queue.
2. The worker no longer expects a reply after delivering a tool result. The platform records the result, makes no new model request and keeps the session paused.
3. The "nudge" message that we planned to send after a budget update is gone. An accepted update, either a new `max_list_cost` or a removal, resumes the budget-paused work by itself.
4. An operator-only action removes the cap, using the SDK `client` and the paused `session`:

```python
unbudgeted_session = client.beta.sessions.update(session.id, budget=None)
print(unbudgeted_session.budget)  # None
```

After this call the paused work resumes, and the resulting `session.updated` event has `budget` set to `null`. The worker treats that event as its cue to drain the queue.

## Risk

Removal cannot be undone: that session can never receive another budget. The action sits behind a confirmation prompt, and the default path sets a higher `max_list_cost` instead. A workflow run that an interrupt paused is not restarted by either update and still needs a `user.message` afterward.